Nudging the model only after it has actually gone quiet requires the harness to watch its output. A step counts as quiet when Claude Fable 5.2 calls tools and returns neither a `text` block nor a `thinking` block containing text, measured with `display` at `"updates"` (beta) or `"summarized"`. Once several such steps occur back to back, a short request for a status line goes in right after the newest tool results, and it remains in `messages` from then on. The vehicle is the beta turn-scoped system message (`clear_at: "next_user_message"`, header `mid-conversation-system-clear-at-2026-08-21`), usable where mid-conversation system messages are supported.